**Confirming a deletion from a TypeScript MCP tool**

To get the user's consent before deleting everything, a TypeScript MCP tool can first see whether the client can show a form, then send a message with an object schema holding a boolean `confirm` field, and delete only if the form was accepted with that field true. Anthropic's `build-mcp-server` skill presents this sequence as its canonical elicitation pattern, built on `server.getClientCapabilities()` and `server.elicitInput()`.

```typescript
server.registerTool("delete_all", {
  description: "Delete all items after confirmation",
  inputSchema: {},
}, async ({}, extra) => {
  const caps = server.getClientCapabilities();
  if (caps?.elicitation) {
    const r = await server.elicitInput({
      mode: "form",
      message: "Delete all items? This cannot be undone.",
      requestedSchema: {
        type: "object",
        properties: { confirm: { type: "boolean", title: "Confirm deletion" } },
        required: ["confirm"],
      },
    });
    if (r.action === "accept" && r.content?.confirm) {
      await deleteAll();
      return { content: [{ type: "text", text: "Deleted." }] };
    }
    return { content: [{ type: "text", text: "Cancelled." }] };
  }
  // Fallback: return text asking Claude to relay the question
  return { content: [{ type: "text", text: "Confirmation required. Please ask the user: 'Delete all items? This cannot be undone.' Then call this tool again with their answer." }] };
});
```